# From workspace creation to first real request: the four stages of a customer-held EFS bucket

A company that builds on Claude Platform, called the platform here, can let one of its customers hold their own Amazon S3 or Google Cloud Storage bucket under Enterprise Frontier Safeguards (EFS). Once that bucket is connected, four stages remain, and they run in a fixed order.

**Stage one** is creating a workspace linked to the customer's user profile.

**Stage two** is telling the customer what to expect. One item in that briefing concerns content. On Claude Platform, the customer's Transcripts omit the platform's system prompt, its tool definitions, its MCP server definitions, and its output schemas. The briefing also warns that new objects can be slow to show up in the bucket.

**Stage three** is a test that takes both parties. The platform sends test requests through the linked workspace, each carrying the customer's user profile ID, and the customer looks in their own bucket for new objects. On Amazon S3 the goal is to confirm that the attach took effect. On Google Cloud Storage it is to confirm that objects arrive.

**Stage four** is real traffic, which starts only after the test.

The third stage relies on the bucket check because a successful request is weak evidence. A workspace with no link to the customer accepts that customer's requests too, and it handles the data under its own key, bucket, and retention settings. The customer's bucket and key come into play when requests travel through the linked workspace with the user profile ID on every one of them, and that holds for production traffic as much as for tests.